**Q: I asked the installer for a particular Claude Code release to match a teammate's setup. How can I be sure that's what I actually got?**

Run `claude --version`. After you give Claude Code's native installer a specific version number, this command prints exactly the version you passed. Suppose you installed on macOS, Linux, or WSL like this:

```bash
curl -fsSL https://claude.ai/install.sh | bash -s 2.1.89
```

Open a new terminal window and check:

```bash
claude --version
```

The output should read `2.1.89 (Claude Code)`. The same check applies when you passed the version number through the Windows PowerShell or Windows CMD installer.